Zoom Agentic Search is available through the Claude Marketplace. An organization that has an existing Anthropic commitment can apply that commitment to buying this AI enterprise search product, which is powered by Claude. The listing carries a "Request to buy" option and invites organizations to contact the team to find the right path for their purchase.